**Q: Where in the Claude Console do I change which geographies my workspace may use for inference? A colleague says the menus are greyed out for her.**

Open the Data residency page at `platform.claude.com/data-controls/residency`. If you land on the **Data controls** page, look for its **Data residency** section. Then:

1. Pick the workspace in the dropdown beside the **Data residency** heading.
2. Under **Inference geo**, choose the permitted geos in **Allowed** and the fallback in **Default**.
3. Click **Save**, followed by **Confirm**.

Missing or disabled menus can mean that your colleague's role doesn't permit the change, and an organization admin can make it for her. On Claude Models on Google Cloud (Anthropic managed), both settings are displayed as read-only for every workspace.